A password prompt is expected when you dump the database of self-hosted Claude Managed Agents on Kubernetes ahead of an upgrade, because the password is left out of the connection string. Any certificate path in that string has to refer to a local copy. Look in your server values file for the string: `migrate.database.url` takes priority, with `database.url` used when it's unset. Insert the old release's number in the output name, then run `pg_dump` piped into `age`, which encrypts with the public key file `cma-backup.agepub`:

```bash
set -o pipefail
PGSSLMODE=require pg_dump -d '<connection-string>' -Fc \
 | age -r "$(cat cma-backup.agepub)" -o cma_server-<old-version>.dump.age
```